# Comparing three Organization endpoints of the Claude API: two lists and one addition

The Claude API's Organization endpoints include calls for telemetry destinations, which are OpenTelemetry destinations registered for an organization, and a call for Claude Academy progress. Three of them are set side by side here by method, path parameters and effect.

| Endpoint | Method | Path parameters | What it does |
|---|---|---|---|
| List Academy Enrollments | `GET` | none | Lists the Academy Enrollments of the organization's members |
| List Telemetry Destination Workspaces | `GET` | `destination_id` | Lists the workspaces on a destination's workspace list, newest entry first |
| Add a Telemetry Destination Workspace | `POST` | `destination_id`, `workspace_id` | Adds one workspace to a destination's workspace list |

Their full paths, in the same order, are these:

```
GET  /v1/organizations/academy/enrollments
GET  /v1/organizations/telemetry_destinations/{destination_id}/workspaces
POST /v1/organizations/telemetry_destinations/{destination_id}/workspaces/{workspace_id}
```

The two `GET` calls list different kinds of item. An Academy Enrollment pairs a person with a course: each one shows a single member's progress in a single Claude Academy course. The items of the telemetry listing are workspaces, namely those on the workspace list of the destination whose ID appears in the path, and the most recent entry leads.

Of the three, only the `POST` call makes a change. It names a destination and then a workspace, and that one workspace joins the destination's list. Its path is the workspace listing's path with `/{workspace_id}` appended.